**It works from my laptop, but claude.ai can't reach it**

An IT engineer at a logistics firm can call his MCP server with `curl` from his desk. When he adds it as a connector on claude.ai, Claude reports "Couldn't reach the MCP server," and his access logs stay empty.

Public DNS resolution is the first thing to check. claude.ai connectors run on Anthropic's infrastructure, and Claude rejects a hostname if any address it resolves to isn't globally routable. His office network may resolve the name differently from the public internet, so the test must come from a network outside his own:

```bash
dig +short your-server.example.com
```

The result should be a globally routable address. A private address such as one in `10.0.0.0/8`, `172.16.0.0/12` or `192.168.0.0/16` means Claude refuses the connection before sending any HTTP request.